# Decision Guide: Where to Go in Claude Desktop for Extensions and Phone Work

Claude Desktop includes chat, Claude Code in the **Code** tab, and Cowork for longer agentic work. Match your goal to the place that handles it.

**You want one view of connectors, skills, and plugins.** Click **Customize** or **Plugins** in the sidebar. All three kinds of extension are managed from there.

**You want Cowork to have a skill, plugin, or connector.** Manage it in that same sidebar configuration, which syncs through your claude.ai account and is where Cowork gets its extensions. The CLI's `~/.claude` directory is not Cowork's source for them.

**You want to change or disconnect a connector.** Connectors are MCP servers with a graphical setup flow. From **Customize** or **Plugins**, open the **Connectors** tab. When the tab is absent, the **Your plugins** section holds your connectors.

**The service you need is missing from the connector directory.** You have two options. One is to add the MCP server manually, and the other is to create a custom connector.

**You want to send work from your phone.** Use Claude Code on mobile. Dispatch is retired.

| Goal | Destination |
| :- | :- |
| Manage extensions together | **Customize** or **Plugins** |
| Disconnect a connector | **Connectors** tab, or **Your plugins** |
| Use an unlisted integration | Manual MCP server or custom connector |
| Send work from a phone | Claude Code on mobile |